Counsel looking into a sales director's expense claims has a folder of chat exports. Most messages mention no one by name and no expense terms, yet she suspects that somewhere a person acknowledged doing something wrong. The internal-investigation skill in Anthropic's claude-for-legal repository, part of its employment-legal plugin, covers this case with its fourth pull criterion: a document is surfaced into the investigation log when it contains an explicit or implicit admission.

The skill gives four example phrases: "I shouldn't have," "I know how this looks," "don't put this in writing," and "delete this." Since a document needs to meet only one criterion, a message reading "delete this" is surfaced even if nothing else in it matches. She adds the exports with `/employment-legal:investigation-add`, and the report after the batch shows which criterion triggered each surfaced item.